A travel-booking chatbot runs on Claude Sonnet 5.5 with a setting that skips the reasoning phase before the first reply. The developer changes the model ID to `claude-opus-5-6`, and every Messages API call now fails with a 400 error.

The cause is this field:

```json
"thinking": { "type": "between_tools" }
```

On Claude Sonnet 5.5, the `between_tools` type turns off up-front thinking. Claude Opus 5.6 rejects that type. Two fixes work. The first changes the type:

```json
"thinking": { "type": "adaptive" }
```

The second removes the `thinking` field from the request altogether. Both leave adaptive thinking on, because Claude Opus 5.6 thinks on every request. If the chatbot should think less, the control is a lower effort level in `output_config`.